A chief technology officer has several working AI prototypes and is still debating internally whether to commit to them at all. Anthropic argued in its December 9, 2025 article on enterprise AI agents that this is the wrong debate: the question for leaders in 2026 "isn't whether to adopt AI agents but how to scale them strategically." In Anthropic's view, the transition requires purpose-built infrastructure of three kinds. The first is models optimized for coding and enterprise workflows. The second is frameworks like the Agent SDK. The third is tools like Claude Code that help teams move from prototype to production faster. This is Anthropic's position, offered alongside its survey of over 500 technical leaders.